**Can I commit a `jj`-to-Escape remap to our repo's `.claude/settings.json` so the whole team gets it in Claude Code?**

No. The setting for this, `vimInsertModeRemaps`, is limited to user settings and managed settings, which means a repository can't remap anyone's keystrokes. The project file `.claude/settings.json` and the local file `.claude/settings.local.json` are both outside its scope.

Each teammate who wants the remap can add it to their own user file, `~/.claude/settings.json`. The other place it can go is managed settings, the configuration that your organization deploys.

```json
{
  "vimInsertModeRemaps": {
    "jj": "<Esc>"
  }
}
```

Wherever it is set, the mapping from a two-key INSERT-mode sequence to Escape works only when `editorMode` is `"vim"`.